**Email reply: "Is there an official Claude SDK for Swift?"**

Hi Dana,

Swift is not among the languages with an Anthropic client SDK. That list has eight entries: Python, TypeScript, C#, Go, Java, PHP, Ruby, and Rust, which is still in beta. Those SDKs are general-purpose Messages API clients, each with an idiomatic, type-safe interface and built-in streaming, retries, error handling, and OpenTelemetry tracing.

What Anthropic does offer in Swift is the Apple Foundation Models library. It is a Swift package that exposes Claude through Apple's `LanguageModelSession` API, so your app would be written against Apple's interface and not against the Messages API directly.

It helps to see where that package sits. Anthropic groups its official Claude API tooling into four kinds: the `ant` CLI, the client SDKs, the `anthropics/anthropic` Terraform provider, and libraries and integrations. The Swift package belongs to the fourth kind. So does OpenAI SDK compatibility, which lets code use Claude through the OpenAI SDK surface. Neither of the two is a general-purpose Messages API client, so please don't budget for the Swift package as if it were a ninth SDK.

You also asked whether the package would run a multi-step agent for the recipe app. Libraries, like the CLI and the client SDKs, leave you sending each request and handling each response. If you want the agent loop, tool execution, and runtime supplied for you, the products that do so are Claude Code, the Claude Agent SDK, and Claude Managed Agents.

Best,
Ren